A developer at a print shop builds a Claude Code mod, an add-on that draws inside a session, to collect poster dimensions. He copied the width field to make a height field, and now Claude Code prints this:

```text
Input "size" is drawn twice; each takes its own key
```

The message comes from the tree that the mod's `ui.render` hook returns. It names a kind of element, here `Input`, and the `key` that two elements of that kind share, here `"size"`. Copying the field also copied its `key`.

He gives each element its own `key`, such as `key: "width"` on one `Input` and `key: "height"` on the other. Any Claude Code message containing `is drawn twice; each takes its own key` has this cause and this fix, whichever kind of element it names.